**`client.beta.models.list` in the Claude Ruby SDK**

`client.beta.models.list` lists models and sends whatever is passed in `betas:` as beta headers. In the Ruby SDK for API version `2026-10-21`, Models calls that need a beta must go through `client.beta.models`:

```ruby
page = client.beta.models.list(betas: [beta])
```

The non-beta `client.models.list` and `client.models.retrieve` no longer take the keyword. A leftover `betas:` there raises nothing, yet the `anthropic-beta` header is not set from it.